`vault_ids` belongs to a group of three optional inputs for a Managed Agents session. Its companions are the agent's `version` and `resources`, where you list any memory stores to mount. They come on top of the two required values, the agent's `id` and the `environment_id`. Sessions aren't resources in the Anthropic Terraform provider (`anthropics/anthropic`), so whichever optional values a session uses should be output from your Terraform configuration alongside the required pair.